The Claude Customer Support Agent README explains how to obtain AWS credentials through IAM (Identity and Access Management). In the AWS Management Console, the developer opens the IAM dashboard, clicks "Users" and then "Create user". On the Set Permission page, the option to select is "Attach policies directly", and the policy to use is `AmazonBedrockFullAccess`. After reviewing and creating the user, the developer clicks Create access key on the Summary page and selects "Application running on an AWS compute service".